**Q: What happens if an impact stat in my appeal has nothing backing it up? Would Claude Cowork say anything?**

That situation comes up in Claude Academy's nonprofit marketing tutorial, "Plan a year-end campaign with Claude." An operations lead uses Claude Cowork to prepare her organization's year-end appeal, and one impact number is in question. Claude tells her that it can't find a source for that figure. The timing matters: she hears this before the appeal goes out, not after it has been sent. It is one of two issues Claude raises at that point in the example, the other being tax wording that an accountant should confirm.